Picture a web handler built on Claude Managed Agents that makes a new agent for each incoming request and then starts a session with it. Every request waits on the creation step, the agents left behind become orphans, and the versioning model is defeated. A cron task or script written the same way has the same faults. The cause is `agents.create()` sitting in repeated code. It should move to one-time setup, with the resulting agent ID persisted for later sessions to reference.